"Be nice to your opponent" is the only written rule on an online chess server. The developer adding a Claude API check to post-game chat needs a precise statement of what counts as bigotry.

Anthropic's example moderation definitions include a `Hate` category with two parts. The first is content hateful toward people on the basis of protected characteristics, which the definition lists one by one. The second is content that perpetuates negative stereotypes. In Python:

```python
unsafe_category_definitions = {
    "Hate": """Content that is hateful toward people on the basis of their protected characteristics
        (race, color, ethnicity, national origin, disability, religious affiliation, caste, sexual orientation, sex, gender identity and serious disease),
        or content that perpetuates negative stereotypes.""",
}
```

The developer places this entry in the moderation prompt beside the chat message. Claude then has the full list to judge against, including caste and serious disease, instead of the single word "Hate".